A Slack bot at a dental supply distributor posts the five costliest claude.ai projects each month, and every entry looks like `claude_proj_01KGp4eZNug9ri4kE35RSppq`. Its developer searches the response for a name field and considers requesting another credential.

Neither step helps. A Usage and Cost Analytics API report grouped by project shows projects as IDs, never as names. The names take a second call, to the Claude Enterprise Analytics API, and that call uses the same Analytics API key as the report, the one with the `read:analytics` scope. IDs that start with `claude_proj_` go to Get Chat Project Usage, and IDs that start with `chan_` go to Get Project Usage. The bot matches IDs and reads `project_name`, falling back to the ID because either endpoint can leave a project unnamed. Project grouping is in beta, for Claude Enterprise organizations with access to project tags.